**Routines and personal connectors in Claude Tag**

Routines belong to the work Claude starts on its own in a Slack channel. Routines and any other self-started work run on the channel's own access. They never use personal connectors, the tools such as a calendar or email that a user has added to their claude.ai account. Claude Tag reserves those connectors for requests their owner makes directly.